How can a Claude API agent on Claude Mythos 5.1 trust that tool arguments match its JSON Schema, given that this model rejects `tool_choice` `any`? It leaves `tool_choice` at `{"type": "auto"}`, where Claude decides whether to call a tool, and marks the tool as strict. The schema guarantee holds when the response's `stop_reason` is `tool_use`. Combining strictness with `any` is an option only on models supporting forced tool use, like Claude Fable 5. The field on the tool definition is `strict`:

```json
"strict": true
```